**Started my Ruby tool runner with `max_tokens: 1024` and now need longer answers. New runner?**

The existing one will do. The beta tool runner in Anthropic's SDKs allows the output token limit to change during the loop, and the Ruby SDK updates it in place:

```ruby
runner.params.update(max_tokens: 2048)
```

Other adjustments depend on which SDK you use. They include appending messages, retrying a turn, and editing a tool result before it's sent for the first time. Content that has already gone out is different: edits to it can fail on a message thread, which the runner uses by default where available, or on models with preserved thinking.